Two jobs share one Claude API integration at an online furniture store. One tags thousands of product listings overnight, and the other investigates why a supplier's stock counts disagree with the warehouse's. The developer wants the first job to be economical and the second to be careful, and she has been trying to get there with prompt phrases such as "be quick" and "be exhaustive".

The Claude API has a parameter for this dial, called effort. It adjusts the tradeoff between thoroughness and token efficiency, and it sits inside `output_config`:

```
output_config: {effort: "medium"}
```

She can give each job its own value, moving lower for tagging where token efficiency matters and higher for the stock investigation where thoroughness matters. `medium` is often a favorable balance, and `max` suits work where correctness matters more than cost. Model support varies, so she checks her model before relying on it.